`MODERNIZATION_BRIEF.md`, `VERIFICATION.md` and `SECURITY_FINDINGS.md` are artifacts of the Code Modernization plugin for Claude Code, and its README suggests a reviewer for each. The brief goes to the approver, who steers execution by editing it. The verification file goes to the approver and a second engineer, who sign it. The security findings and the accompanying patch go to a security engineer, who applies the patch.